Every science worksheet from Anthropic's `k12-lesson-differentiation` skill, whether for the Below, At or Above tier, offers students two sentence supports under the line "You can use these sentence supports:". The first is "I claim ____. My evidence is ____. This supports my claim because ____." The second is "I thought ____ but I observed ____. Now I think ____."